**The session event stream during a workflow run**

The session's event stream is where run events arrive when an agent in Claude Managed Agents (beta) starts a workflow run, the background execution of a program that directs many agents. For detail on individual participants, each agent in the run works in a session thread, and those threads can be listed, read and streamed. Workflow runs come from dynamic workflows, a setting of the `multiagent_20261001` type, which Amazon Bedrock doesn't support.